**I maintain a Claude Code plugin and would love to ship a companion plugin alongside it, but let people get rid of the companion if they don't want it. Does the manifest have anything for that?**

It does, starting with Claude Code 2.1.331, which added `optionalDependencies` to plugin manifests. Plugins listed there get installed together with the plugin that lists them, yet users can disable or uninstall each one on its own.

A related change in the same release affects what users see during updates. The plugin auto-update notice now names plugins it newly installs as dependencies, and it lists them separately from the plugins it merely updated.